**An older scripted run that started in auto mode unasked**

A non-interactive Claude Code run that began with a classifier model reviewing its calls, although nobody had chosen that, fits a behavior of versions earlier than v2.1.302. On those versions, runs that fetched no feature flags, such as ones with `DISABLE_TELEMETRY` or on a third-party provider, could begin in auto mode. This applied to both `claude -p` and the Agent SDK. Since v2.1.302, an unset permission mode means Manual mode, so request auto mode explicitly with `--permission-mode auto` or the SDK's permission mode option.